**Fixing `Invalid entity_type` when matching in TRES**

The error `Invalid entity_type` appears when an uppercase entity type is sent while linking a TRES sub-transaction to an ERP invoice or bill; the accepted values are lowercase `"invoice"` and `"bill"`. Types matter in the match list too: each `SubTxMatchInput` carries `subTxId` as a string and `depositAccountId`, the integration account id, as an integer. The response holds `results { subTxId entityId depositAccountId }`. These rules, as the TRES Finance plugin's `tres-invoice-bill-matching` skill for Claude Code states them, apply to `matchApAr`:

```graphql
matchApAr(entityType: $entityType, matches: $matches) {
  results { subTxId entityId depositAccountId }
}
```